**Ending a cookbook with guidance instead of a generic summary**

"Consider applying this to X... Next, try Y..." is the model for how a Claude cookbook notebook should close, because it is actionable guidance. A closing line like "We've demonstrated how the SDK enables..." counts as a generic summary and should be avoided. Both sample sentences appear in the rules for conclusions in cookbook-audit, the skill in the anthropics/claude-cookbooks GitHub repository that audits notebooks against a rubric.